**Will I get any heads-up before an environment key expires? We self-host Claude Managed Agents on Kubernetes, and I'd like something to alert on.**

Yes, in the server's logs. Once an environment key (the credential that the dispatcher or your own polling workers present to the server) enters its last 30 days, the self-hosted Claude Managed Agents server writes a warning for every request made with that key. Match on the start of the message:

```
environment key is within 30 days of expiry
```

Since the warning is tied to requests that use the key, track the expiry date of any rarely used key separately. Environment keys are valid for 365 days in total.